`workspaceId` is a constructor option on two beta clients in the Anthropic TypeScript SDK family: `AnthropicAws` for Claude Platform on AWS and `AnthropicGoogleCloud` for Claude Models on Google Cloud (Anthropic managed). It supplies the workspace ID. Each client can instead take the ID from its own environment variable:

- `AnthropicAws` (from `@anthropic-ai/aws-sdk`): `ANTHROPIC_AWS_WORKSPACE_ID`
- `AnthropicGoogleCloud` (from `@anthropic-ai/google-cloud-sdk`): `ANTHROPIC_GOOGLE_CLOUD_WORKSPACE_ID`